**Briefing: Lazy AI's Reported Results with Claude 3.5 Sonnet**

*Subject.* Lazy AI is a platform on which users build web applications by writing conversational prompts. It integrated Claude 3.5 Sonnet for coding tasks. With that model in place, the platform could produce full-stack web apps from what users typed, handle cloud deployment processes automatically, and raise code quality while cutting errors.

*Reported figures.* Anthropic's Lazy AI case study gives three numbers for the platform after the integration:

| Measure | Reported figure |
|---|---|
| Code generation requiring multiple rounds of fixes | Reduced by 51% |
| Success rate for first-attempt feature implementation | 73% |
| Accuracy in generating syntactically correct JavaScript code | Rose to 64% |

*What each figure was said to bring.* The case study ties the 51% reduction in code needing repeated fixes to streamlined development workflows and improved efficiency. It credits the 73% first-attempt success rate with faster realization of ideas in fewer iterations. It presents the 64% JavaScript syntax accuracy as a more reliable foundation for web applications.

*Reading the numbers.* The three percentages are of different kinds. The 51% figure is a reduction, meaning a change in how much generated code needed several rounds of repair. The 73% and 64% figures are levels that the platform reached, one for features implemented on the first try and one for JavaScript that was syntactically correct. All three describe Lazy AI's platform with Claude 3.5 Sonnet as the integrated model.